**Shortening how long a sign-in lasts**

Contractors come and go every few weeks on Mei's game studio team. As engineering manager, she wants a departing person's Claude Code session to run out sooner than a full working day.

Her studio runs Claude apps gateway, the private HTTPS endpoint that developers sign in to through the identity provider. Session lifetime is set by `ttl_hours` in the `session` block of `gateway.yaml`, next to `jwt_secret`, the JWT signing key. Anthropic's AWS example, which is a working example rather than a supported production deployment, sets eight hours:

```yaml
session:
  jwt_secret: ${GATEWAY_JWT_SECRET}
  ttl_hours: 8
```

Lowering `ttl_hours` toward 1 gives tighter revocation, so Mei asks her platform engineer to reduce the number. The `${GATEWAY_JWT_SECRET}` form shown is the ECS one. On EKS the same field reads `${file:/secrets/jwt-secret}`.